**I asked for `<plan>` tags in my Claude Agent SDK plan mode prompt, but suppose the output has none. Should I throw it away, or save whatever came back?**

Neither, unconditionally. The Claude Cookbook chief of staff notebook, which runs a Python agent with `permission_mode="plan"` so that it plans without executing, uses the raw content directly when no `<plan>` XML tags are found, but only when that content is substantial: more than 500 characters. Its helper for Write tool captures does this for each captured `content` string:

```python
min_fallback_length = 500

if content and len(content.strip()) > min_fallback_length:
    return content.strip(), "Write tool capture (no XML tags)"
```

Untagged content of 500 characters or fewer is rejected. The threshold prevents empty plan files while still preserving partial information.